# Worked example: MCP behavior that differs between Claude Code versions

A developer compares an old Claude Code installation with a current one and notices two differences in how Model Context Protocol (MCP) servers appear.

**A project server is no longer approved in a new folder.** She copies an untracked `.claude/settings.local.json`, which holds approvals for servers in `.mcp.json`, into a freshly cloned repository. Before v2.1.207, Claude Code applied those approvals even in a folder she had never trusted. The current version first runs git to check whether the file is tracked, and it runs that check only in a trusted folder, so the approvals wait for the workspace trust dialog. She runs `claude` in the folder and accepts the dialog. The wait would not apply in her own configuration home, which is her home directory or a directory whose `.claude` she has set as `CLAUDE_CONFIG_DIR`.

**The `cached` status is missing.** A colleague's `/mcp` panel shows a remote server as `cached 2h ago · connects on first use · 5 tools`. That status, which also appears in the `/plugin` manager, means the tool list of a previously used HTTP or SSE server came from the discovery cache saved in an earlier session, and the tools are usable from the first message. Whether it appears depends on the version:

| Claude Code version | Discovery cache |
|---|---|
| Before v2.1.221 | Not available |
| From v2.1.221, before v2.1.238 | Was on by default |
| v2.1.238 and later | Off by default unless a gradual rollout enabled it for the account |

She sets `MCP_DISCOVERY_CACHE=1` to turn the cache on; `0` would opt out of the rollout. For one server she wants kept out of the cache, she sets `discoveryCache` to `false` in its configuration.